**Q: I've worked in FP&A for years, and forecast prep eats my week. What did the finance team at Advantage Solutions do with Claude?**

Ash Gupta, Director of Financial Planning and Analysis at Advantage Solutions, automated the assembly work behind the forecast in Claude. He had been spending about 10 hours on slides, commentary and validation, a recurring weekly workload, and the automation compressed it to under 30 minutes. Gupta was one of the super-users who emerged in the retail services company's 150-person Claude pilot. He described the change this way: "Claude took all of that off our plate. Now we're doing what finance is supposed to do: finding the insight and driving the decision." He called it "a meaningful shift for a team supporting a business of this size."